**Ruby: where does my old `context_token_threshold` number go now?**

Into the trigger's `value`. The Claude Ruby SDK for API version `2026-10-21` drops the `compaction_control:` option, and the tool runner relies on server-side compaction, which summarizes the conversation inside the API. A threshold of 100,000 tokens looks like this:

```ruby
runner = client.beta.messages.tool_runner(
  # ...
  betas: ["compact-2026-01-12"],
  context_management: {
    edits: [{type: :compact_20260112, trigger: {type: :input_tokens, value: 100_000}}]
  }
)
```

Include the `compact-2026-01-12` beta alongside the edit. Check your number before copying it over, because the trigger must be 50,000 tokens or more. A smaller `context_token_threshold` has to be raised to at least that minimum.